**Q: If I come back to a half-finished migration with the single-agent-loop skill, it picks up from the plan file instead of redoing the audit, right?**

Yes, provided the plan file is in the repo. The single-agent-loop skill in Anthropic's anthropics/single-agent-loop-kit repository tells Claude to start at step 0, the audit, unless `single-loop/PLAN.md` already exists. When that file is present, Claude reads it and resumes in a fixed order: it goes to the first unticked box in the plan's status list, and then to the first unticked item in its worklist, the list of changes to make. Without `single-loop/PLAN.md`, Claude begins with the audit.